A subscription-tracking app promises to locate the "Manage plan" link on streaming services' account pages. On one site the link sits far down in the footer, and it never shows up in the element list that the agent gets back.

That is how `read_page` works by default in the browser use tool (`browser_toolset_20260801`) on the Claude API. The member returns the page's accessibility tree as text, and its `filter` input sets the coverage:

- With `filter` omitted, every visible element is returned.
- With `"interactive"`, only visible interactive elements are returned.
- With `"all"`, elements outside the viewport are included too.

The footer link therefore needs this input from a supported model such as `claude-haiku-5-5`:

```json
{ "filter": "all" }
```

The application's own browser code implements all three cases. Changing a plan modifies an account, so a human should confirm that step.